**Q: Is clicking through the Claude Console the only way to set a workspace's inference geo rules? We manage config as code.**

No, the Admin API handles it. Both settings, `allowed_inference_geos` (the geos that the workspace may use) and `default_inference_geo` (the fallback when a request omits `inference_geo`), go inside the `data_residency` object of a Create Workspace or Update Workspace request.

Updates only touch what you send, and an omitted field keeps its current value. This Update Workspace fragment changes the default and leaves the allowed list as it was:

```json
{
  "data_residency": {
    "default_inference_geo": "us"
  }
}
```

The default has to be one of the allowed geos, so `"us"` must already be on that workspace's list.